A workforce planner at a hotel group has a meeting in an hour and needs a fast read on the planning figures before recommending anything. A colleague in IT mentions a Claude add-on for their planning software, and the planner wonders whether it is meant for someone in his role or only for accountants.

The add-on is the Pigment connector, which lets people analyze data from their Pigment workspace without leaving Claude. Its Claude marketplace listing names the intended audience directly, calling it "Ideal for finance teams, analysts, and planners who need quick insights from their planning data to make informed decisions." Planners appear there alongside finance teams and analysts, and the need described, quick insights ahead of a decision, matches his situation. He can add it through the listing's "Add to Claude" link.